A newcomer may want to know what Claude is capable of, how to word a first prompt, and how to bring their own files and tools into a task. Claude Academy addresses those three questions in one place. The item to open is Getting started with Claude, which sits in the "Start here" part of the collection named "Claude for personal use."